A staging teardown script at a trail-guide writing app ran against the wrong organization and deleted an outdoor retailer's customer record. A new record now exists, but the retailer's storage refuses to activate with the setup commands that were emailed earlier.

In Enterprise Frontier Safeguards (EFS), that record is the user profile. When a bucket's activation is refused after the platform deleted the customer's user profile, the registration has to be replaced:

1. Delete the bucket's existing registration.
2. Register the retailer's bucket again, using the retailer's current user profile and a new bucket name.
3. Give the retailer the new file and commands from **Finish setup**.

The second registration can't keep the earlier bucket name, and the retailer works from the newly issued file and commands in place of the emailed ones.